To skim twenty events from a long agent session, the developer of a genealogy-research tool pipes a listing through `head`. A colleague asks why he doesn't ask the Anthropic CLI (`ant`) for twenty directly, and he answers that `--limit 20` kept returning more.

List endpoints in `ant` auto-paginate, meaning the CLI fetches one page after another. `--limit` sets only the server page size, so it does not bound the total. The global flag `--max-items` is the one that caps how many results are returned overall:

```sh
ant beta:sessions:events list --session-id session_01... \
  --max-items 20 --format json
```

The `--format json` matters when he runs this by hand. At a terminal with no `--format`, list commands open the interactive `explore` view, which ignores `--max-items` on lists. Sessions and their events are beta resources, reached through the `beta:` prefix.